**Getting frames and start notices from Zoom video on Linux**

A Linux app built on the Zoom Video SDK needs to learn two things from the Raw Data Pipe: when a new frame is ready and whether video is running. Frames arrive through the first callback below. Status arrives through the second, and the value `RawData_On` indicates that video has begun.

```cpp
void onRawDataFrameReceived(YUVRawDataI420* data) override
void onRawDataStatusChanged(RawDataStatus status) override
```

In the Zoom plugin's Linux guide, from Anthropic's knowledge-work-plugins repository, both overrides belong to a C++ class that derives from `IZoomVideoSDKRawDataPipeDelegate`.